**Turning an existing file into a transcript on Zoom**

A developer may already have media saved as a file or as an object in storage and want a transcript back, either as a JSON payload or as transcript files. For that combination of input and output, the partner-built Zoom plugin for Claude recommends Zoom AI Services Scribe. The recommendation appears in the plugin's Scribe Transcription Pipeline use case, published in the anthropics/knowledge-work-plugins repository on GitHub.